A developer of a podcast show-notes agent asks the ant CLI to open his Claude Managed Agents session in a browser, and the tab reports `ERR_FILE_NOT_FOUND`:

```bash
ant beta:sessions connect sesn_011CZkZAtmR3yMPDzynEDxu7 --web
```

The error comes from how the latest version of `ant` launches the Claude Console's session viewer. It opens a file in the system's temporary directory, and that file redirects the browser to the viewer's URL. A browser unable to access that directory shows an error such as "File not found" or `ERR_FILE_NOT_FOUND` in place of the viewer.

Although the URL can be opened only once, this failed attempt does not count as opening it. He copies the URL from his terminal and pastes it into a browser's address bar on the same machine, within 2 minutes of the CLI printing it.